A veterinary clinic network runs its appointment-reminder agents on self-hosted Claude Managed Agents 0.15.0. The engineer planning the upgrade assumes that swapping in the new release is the whole job, although all outbound model traffic leaves through a company gateway and all inbound traffic crosses a firewall.

That assumption doesn't hold for this setup. An upgrade of self-hosted Claude Managed Agents from 0.16.0 or earlier needs extra network preparation whenever a proxy, a firewall, or a model gateway sits on the path into or out of the server. Without it, requests to the new release or its model calls can fail.

Timing matters too. Unless a particular step says otherwise, the engineer does this preparation while the old release is still running, and edits settings only in the new release's files.